A school-administration product turns attendance data into weekly Excel workbooks and Word letters. Its developer, whose company buys through AWS, has sketched a home-made pipeline with a document generator, a container for running scripts and a queue for bulk jobs.

Claude Platform on AWS, the Anthropic-operated service accessed through an AWS account, has matching Claude API features:

- **Agent Skills:** pre-built and custom Skills use the same `container.skills` parameter as the Claude API. The pre-built PowerPoint, Excel, Word and PDF Skills need no extra setup.
- **Code execution tool:** code runs in Anthropic's managed sandbox.
- **Batch processing:** batch requests handle high-throughput workloads such as the weekly run.
- **Files API:** files are uploaded and then referenced across requests.
- **Tool use:** all tool use capabilities are available.
- **Streaming:** full SSE streaming supports real-time responses.

The Excel and Word Skills cover the two output formats, and a custom Skill goes through `container.skills` as well.